`read:org_audit` bundles read access to several APIs into one Enterprise Admin API key scope. For Admin API user management, it opens every read endpoint. The same is true for the Compliance API, where all read endpoints are included. In the Plugins API, it covers every `GET` endpoint. The scope is read-only, and only the primary owner of the Claude Enterprise organization can create a key holding it.